**The catalog update that ended halfway**

A university's IT group runs a Claude Opus 5.6 agent through the Claude API to refresh course listings each term. One morning half the departments are untouched. A scheduling agent had left a note saying that editing the science listings "might be risky," and the catalog agent stopped there. On another run it halted because renaming a course also changed a page's sort order.

Both are known tendencies. In agentic tasks, Claude Opus 5.6 can be more cautious than the job requires: it might pause over a minor side effect, or take another agent's warning as a rule and leave work unfinished. The remedy to try is text at the end of the system prompt that says when to continue, when to check in, and when a user's permission is enough. Its effect varies by task, so test it, including on tasks where stopping is correct.